A general counsel has just added the Litigation Legal plugin in Claude Cowork. Her company is nearly always the defendant, her department has its own tolerance for risk, and she expects to retype that background at the start of each matter.

The plugin has a skill for capturing it: /cold-start-interview, the house cold-start for the litigation plugin. The interview branches by role (in-house, firm associate or solo) and by side (plaintiff, defense or both). It captures risk calibration, landscape and house style, and then writes the practice profile. The general counsel runs /cold-start-interview and follows the in-house and defense branches, answering with her department's practices. A firm associate who handles plaintiff work, or a solo lawyer who takes both sides, would use the same skill and follow different branches.